Saving $1 per million input tokens and $5 per million output tokens is possible without leaving the Fable family on Claude's Message Batches API. A batch with 10 million input tokens and 1 million output tokens costs $75 on Claude Fable 5 or Claude Fable 5.1, whose rates are $5 and $25 per million. The same token counts cost $60 at $4 and $20 per million, the rates of Claude Fable 5.2.